An engineering manager pays for Code Review across a dozen repositories. One of them gets far more activity than the rest, and he worries that it will consume the month's money and leave nothing for the others.

Claude Code 2.1.354 added optional monthly spend limits per repository in Code Review admin settings. They exist so that a busy repository doesn't use up the budget.

An admin can apply them in two ways. One is to set a default limit for each repository, and the other is to set a limit for just one repository. For his case, he can open Code Review admin settings and put a monthly limit on the busy repository alone, or set a default if he wants each repository capped. The limits are optional, so an admin chooses whether to set them.